**Chats and Cowork tasks in a Claude Desktop export zip file**

A Claude Desktop export zip file for Claude for Government includes the chats and Cowork tasks that fall in the date range you select, and archived tasks are among them. Each comes with its attached files, its output files, and what Claude read from files and connectors. One step remains on the new computer: you must trust each chat or task the first time you continue it.